Claude Code 2.1.340 or later got better at sending large chats on slow connections, according to Claude for Government release 2026.12.16.1. The improvement came with an exception: it did not apply where Claude Code is set up to use a web proxy or custom certificates.